An interactive fiction app on the Claude API lets players continue a single adventure for hours. Long stories keep growing toward the context window limit, the most that the model can take in at once. As a stopgap, the developer makes a separate request asking for a recap and splices the result over the early chapters.

Compaction covers this case. It is intended for conversations likely to reach or exceed the context window limit. Earlier context is summarized into a compaction block, and the summarizing happens server-side, so the home-made recap request is no longer needed.

A related pattern, context editing, clears old tool results and thinking blocks without summarizing. The story's bulk is narrative that should carry forward in condensed form, which makes compaction the better match. Compaction works within a session; state that must persist across sessions belongs in memory instead.